**`organization_type` came back `null`. Bug?**

*One record in my List organizations response has no type. I thought the field was always populated.*

A `null` there is expected. In the Compliance API's List organizations response, `organization_type` takes these values:

- `claude_enterprise`: a claude.ai organization on the Enterprise plan
- `claude_team`: a claude.ai organization on the Team plan
- `claude_platform`: a Claude Console organization
- `null`: an organization of any other kind, such as a claude.ai organization on another plan

Make the field nullable in your schema. Anthropic can also add values, so your parser should not fail on an unfamiliar string. Route any value you don't recognize through the same branch that handles `null`.